**A rule copied from the removal code**

A textile mill's developer already has code that removes staff from the company's Claude Enterprise organization, and it skips administrators because the Admin API's removal endpoint can't remove members with an administrative role. When adding a "log out on all devices" feature, he copies the same check.

The check is too strict for `POST /v1/organizations/users/{user_id}/sign_out`, the member sign-out that is in beta. A key with the `write:members` scope can sign out everyone except the organization's primary owner. That covers owners, members with the `membership_admin` role, and members whose custom roles include the permission to manage owners. The only exclusion to keep is `primary_owner`, which returns 400 `cannot_sign_out_primary_owner`.

There is a manual path too: owners and the primary owner can sign out those same people with **Sign out everywhere** on the Members page. An owner can't use that action on their own account.